**Where to keep identity and `safe.directory` on a runner**

Non-secret git settings on a Claude Code self-hosted runner, including identity and `safe.directory`, belong in the system git configuration when Anthropic serves git for the runner's sessions. Three user-level locations are unsafe because the runner removes and rewrites them: `~/.gitconfig`, the entire `$XDG_CONFIG_HOME/git` directory (which defaults to `~/.config/git`), and whichever file `GIT_CONFIG_GLOBAL` points to when it is set. Together they form the global git config, and the flag that causes their replacement is `--use-anthropic-git-proxy`. Self-hosted environments are a public beta for Team and Enterprise plans.